**Q: I'm about to build a recurring job on top of the claude.ai audit log export. Any reason not to?**

Yes, three limits. The audit log export, found on the **Data and privacy** page under **Organization settings** in claude.ai, has a capped lookback window. Its only output is a CSV that an owner or primary owner downloads. It also gives no access to the content of chats, files, or projects.

For ongoing programmatic use, standardize on Anthropic's Compliance API, which is significantly broader. Your job can read events from the Activity Feed (`GET /v1/compliance/activities`) with any key that has the `read:compliance_activities` scope. In a Claude Enterprise organization, a Compliance Access Key with the relevant scope also reaches claude.ai chats, files, and projects, which the export never includes.